Sessions of a Managed Agents deployment get a mounted GitHub repository's default branch unless told otherwise. To work from a different branch, the request supplies `{"type": "branch", "name": ...}`. To fix the code at one exact commit, it supplies `{"type": "commit", "sha": ...}` with the full SHA, which must be hexadecimal and 7 to 64 characters in length. Either object is the value of `checkout` on a `github_repository` entry in `resources`, in the beta Claude API's `POST /v1/deployments` body.

```json
{
  "type": "github_repository",
  "url": "https://github.com/example-org/example-repo",
  "checkout": {"type": "branch", "name": "release"}
}
```